Some errors end a Claude Managed Agents session (beta, Claude API) rather than a single turn: the session is headed for the `terminated` state. A client can tell from the `error` object of the `session.error` event, where `retry_status` has the type `terminal`. This differs from `retrying`, under which the server retries automatically while the client waits, and from `exhausted`, under which the turn is dead but a new prompt may be sent.